**Q: Where in my Claude account can I pull up old invoices? I deleted the emails.**

Any invoice for a Claude Pro, Max, or Ultra plan bought on the web can be opened from your account, so you don't need the emails:

1. Open **Settings > Billing** (claude.ai/settings/billing).
2. Locate the **Invoices** section.
3. Click "View" beside the invoice you want.

These steps apply to web purchases only. When a subscription was bought through Claude for iOS or Claude for Android, Anthropic doesn't issue the invoices. The Apple App Store or Google Play handles billing, and the receipts are kept in your app store account.